**How a Linked billing customer's credential can come to an end**

Linking a customer through Linked billing, part of the Claude Platform OAuth beta, gives an app an access token that bills only that customer and, with offline access approved, a refresh token for renewing it. Several events stop these tokens from working, and they differ in cause and reach.

The calendar is one cause. Each refresh response reports `expires_in` for the access token and `refresh_token_expires_in` for the refresh token, both in seconds. However often you refresh, the refresh token lasts no longer than 1 year from the code exchange. Schedule a new link before that date.

A late reuse is another. Refresh tokens are good for one use, plus a single repeat within 30 seconds to recover a lost answer. Sending one again past that 30-second mark ends the connection, and the customer must be linked anew. For this reason automatic retries are switched off for the refresh request, in the HTTP client and in any proxy.

Sometimes you end the credential on purpose. Anyone who obtains an access token can bill the customer until it expires, so a leak is answered by unlinking the customer and then linking them again. A refresh token that was lost rather than leaked needs only the new link. Keeping both tokens and their expiry times in a secret store that only the refreshing service reads lowers the exposure.

The widest effect comes from the workspace. Requests made with customer tokens run in the workspace set as the app's default, and archiving it revokes every token in it.